Drafting a forecasting question in Claude is covered by a set of six tools. Four of them put a verb in front of a question draft: `create_question_draft`, `get_question_draft`, `list_question_drafts` and `replace_question_draft`. The other two are `draft_questions` and `create_question_from_draft`. This set belongs to Mantic, the Claude marketplace listing that says it helps users find forecasting questions and inspect probabilistic forecasts and their reasoning.